**Q: So in the Claude for Healthcare fraud-detection skill, Claude reviews the findings from all 22 detectors, correct?**

Not quite. In the Adjudicate stage, Claude serves as a per-finding judge on the gray-area detectors, of which there are four: D2 unbundling, D4 medical-necessity, D7 outlier and D13 global-period.

Those detectors raise questions a rule engine cannot settle. Examples include whether a modifier-59 pair was clinically distinct, whether a utilization outlier is explainable by case mix, and whether a secondary diagnosis satisfies the LCD (local coverage determination). The 22 detectors themselves, D1 through D22, run earlier in the Detect stage with no model calls.